**Choosing what a Jira Cloud search returns**

Asking for everything in a Jira Cloud search is slow, which is the warning that the `jira-api` skill of Anthropic's Jira plugin (anthropics/claude-tag-plugins) attaches to `"*all"`. The alternatives are `"*navigable"` or naming the wanted fields in an explicit list, and all three choices go in the `fields` key of the search body sent to `/rest/api/3/search/jql`. The values `transitions`, `editmeta`, `changelog`, `names`, `schema` and `renderedFields` belong to a different key, `expand`.